**How to read the cash-flow-snapshot workbook**

The cash-flow-snapshot skill in Anthropic's small-business plugin always delivers an XLSX workbook with its 30/60/90-day cash forecast. The skill tells Claude to read `xlsx/SKILL.md` before building it, to produce three sheets named Summary, Detail and Risks, and to save the file as `cash-flow-snapshot-[YYYY-MM-DD].xlsx`. An owner or bookkeeper can review it in this order.

1. **Start on Summary.** It holds the forecast table with confidence bands. Beneath each window's row are inline sub-rows for the individual transactions that make up the figure, green for inflows and red for outflows. They let you audit an estimate without switching sheets.

2. **Move to Detail to follow the timing.** All transactions are grouped by window and sorted by date within each group. A running net column shows cumulative inflows minus outflows inside the window, and a subtotal row closes each window with total inflows, total outflows and net. If a window is empty, it still appears, with a "No transactions in this window" placeholder row. Past transactions are greyed out in a separate section at the bottom for reference.

3. **Finish on Risks.** Each flagged risk is listed with its dollar impact and the window it affects. The flags come from a scan for conditions that push the low-band estimate (the lower edge of the confidence range) negative or create a liquidity crunch. Each is a single line, and the skill limits them to the top 5 by severity, with the largest dollar impact first.